Developers who want to integrate the Zoom Meeting SDK into an Unreal Engine project work through a wrapper, and that wrapper has both a C++ side and a Blueprint side. Guidance on this integration is part of the partner-built Zoom plugin for Claude, published in the `anthropics/knowledge-work-plugins` repository on GitHub. The document that handles the topic is titled the Meeting SDK Unreal Guide.